# Decision guide: MDM profiles or a bootstrap server for Claude Desktop

An administrator rolling out Claude Desktop with third-party inference has two ways to deliver managed configuration. One is to push it through mobile device management (MDM). The other is a bootstrap server: an HTTPS endpoint that the organization runs itself, which checks each user against the organization's identity provider and answers with that user's configuration in JSON.

**Choose MDM when** a single configuration, or a handful of group-scoped profiles, covers every device. This route is simpler, and most MDM products can already distribute profiles by role.

**Choose a bootstrap server when** either of these holds:

- The organization has no MDM.
- Settings differ too much between people for per-group profiles to be practical. Typical cases are gateway credentials issued per user, model allowlists that differ per team, and OpenTelemetry attribution per user.

**How much should the response vary?** Running a bootstrap server does not oblige anyone to build per-person logic. Handing one default profile to every entitled user is a valid design. Branch on user or group only in the places where individual credentials, model allowlists or telemetry attribution call for it.

**What the choice costs.** Claude Desktop trusts the bootstrap server completely. The response is able to set inference credentials, the egress allowlist, MCP servers and any other key in the published schema. An attacker who controls the endpoint has in effect compromised credentials, so an organization that picks this route takes on three duties: limit who may deploy the service, keep a log of every response, and harden it to the standard of any service that issues secrets.